Moving from raw data to finished slides can happen in one place, with no hopping between an analysis tool and a presentation tool. A presenter who has external information and wants findings that are ready to show can bring that information into the deck and have Claude help analyze it there. The product for this job is Claude for PowerPoint, Anthropic's add-in that works inside the presentation itself.